**Which Claude models can I use for batch jobs?**

*I'm choosing a model for a big offline evaluation run. Is bulk async processing limited to a few models, or can I pick freely?*

You can pick freely. Batch processing through the Message Batches API, which accepts many Messages API requests together and processes them asynchronously, is available on every Claude model. Models such as `claude-opus-5-5`, `claude-sonnet-5-6` and `claude-haiku-5-5` are all supported, so choose the one that suits your evaluation.

Individual add-ons can have narrower support than batching itself. The extended output beta (header `output-300k-2026-03-24`) is one example: on Claude Opus 5.6 and Claude Sonnet 5.6, a request for more than 128,000 output tokens fails even with that header, although both models support ordinary batches.